A workshop agenda might live in a booking system at the path `/events/spring-workshop/agenda` while the MCP server offers it to Claude Code as `agenda://spring-workshop`. The mismatch is fine, since the person who writes the MCP server picks that second address independently of the storage system. Each resource an MCP server offers must have an address like this, and the term developers use for it is URI.